A platform team shares an internal Claude Code plugin across forty engineers. Twice now, a small edit to a skill made results worse and nobody noticed for a week. The team lead also worries about what happens when a new model is released, and a manager has asked whether the plugin helps at all.

Plugin evals, run with `claude plugin eval` in Claude Code v2.1.269 or later, address all three concerns. They measure how reliably the plugin leads Claude to the right outcome, catch regressions when the plugin changes or a new model is released, and show what the plugin contributes compared with no plugin.

The tool is meant for plugin and skill authors who already have a working plugin, and for teams that gate plugin changes in CI on the score. Every run is a real model call on the team's account.